`<messages>` and `<categories>` are the two XML-like blocks that separate the inputs in Anthropic's Python batch content moderation prompt for Claude. Within `<messages>`, each user message is a `<message id={idx}>{msg}</message>` element, and the elements are separated by newlines. Within `<categories>`, each unsafe category occupies its own line. The f-string inserts both prepared strings:

```
Messages:
<messages>
{messages_str}
</messages>

Unsafe Categories:
<categories>
{unsafe_category_str}
</categories>
```